"Best practices for computer and browser use with Claude" is an article that Anthropic published on May 13, 2026. It offers practical guidance for developers who build computer and browser use integrations with the Claude model family, ranging from simple configuration changes to more advanced integration patterns. Anthropic released a new demo implementation together with the article. The demo encapsulates some of the practices described and provides additional tools for developing on top of Claude's computer use capabilities.